**Q: I gather Shopify alone probably isn't enough for a margin-by-product report. Is that true?**

That is true in most cases. The report-builder skill in Anthropic's small-business plugin treats Shopify as the best source for anything grouped by product. Shopify supplies orders, SKU-level revenue, variant performance, fulfillment status and refunds. The gap is on the cost side: the skill notes that COGS (cost of goods sold) usually is not in Shopify. Margin metrics therefore need QuickBooks or an uploaded cost file. Shopify can provide the revenue per product for such a report, while the costs have to come from one of those two places.